The current Claude tokenizer, which turns text into countable tokens, arrived with Claude Opus 4.7 and is used by Claude Haiku 5.5. On it, 1M tokens corresponds to roughly 555k words, or about 2.5M Unicode characters. Models that predate this tokenizer fit about 750k words into 1M tokens. For Claude Haiku 5.5, whose context window is 1M tokens, 555k words is the estimate that applies.